An agent has finished a bill-of-materials file for a construction estimating app, and the developer needs it on his server. His stopgap is asking the agent to paste the contents into a message.

Claude Managed Agents (beta) has a direct path. The agent writes output files to `/mnt/session/outputs/` inside its sandbox, and the Files API exposes them. He lists files with the session ID as `scope_id`, then downloads by file ID. In the Python SDK:

```python
files = client.beta.files.list(scope_id=session.id, betas=["managed-agents-2026-04-01"])
for file in files:
    print(file.id, file.filename)

if files.data:
    content = client.files.download(files.data[0].id)
    content.write_to_file("/tmp/output.txt")
```

The list call goes through `client.beta.files` with the `managed-agents-2026-04-01` header, and the download uses `client.files`. This snippet saves the first file; the printed filenames help pick another when a session produced several.